**What release 3.0.0 of the Claude Enterprise MCP tunnel stack contained**

December 15, 2026 was the release date of version 3.0.0 of the tunnel stack, the set of components an organization deploys to run an MCP tunnel in Claude Enterprise. The release marked two firsts: no Helm chart 3 had been published before it, and neither had the reference Docker Compose file.

The Helm chart, which is the package used to deploy the stack on Kubernetes, was named `tunnel` and carried version `3.0.0`. Its digest, the `sha256:` value that identifies it, was:

```text
sha256:0a37c8cdadc366611c92db24d0c13bb616484d036acf7454b1d275fe9d92aa17
```

Two container images accompanied the chart. One was the tunnel client image, `tunnel-client`. The other, `tunnel-gateway`, did double duty: it was the proxy image, and it also ran the setup component. That is why the release listed three components and no separate setup image.

Both images were published for two platforms, `linux/amd64` and `linux/arm64`, so release 3.0.0 covered Linux machines of either architecture.

The setup component also determined one cryptographic detail. When it created a certificate authority (CA), the entity that issues certificates, that CA used ECDSA P-384. The statement concerns a CA made by the setup component in this release. An engineer inspecting such a CA from a 3.0.0 deployment should therefore expect ECDSA on the P-384 curve.